Video injection in the Zoom Video SDK for Linux has its interface in `zoom_video_sdk_video_source_helper_interface.h`, and virtual audio has its interface in `zoom_video_sdk_audio_send_rawdata_interface.h`. Both are feature-specific headers kept in a `helpers/` folder. One level up are `zoom_video_sdk_api.h`, `zoom_video_sdk_def.h`, `zoom_video_sdk_interface.h` and `zoom_video_sdk_delegate_interface.h`. The project structure shown in the Zoom plugin's `video-sdk/linux` skill places this whole header tree under `include/zoom_video_sdk/`.